**Letting the guided demo's agent look things up**

The first ability added to the agent in the guided demo of Anthropic's `anthropics/agent-sdk-workshop` repository is lookup. At the baseline the agent is only chat with a system prompt. It gains research tools from the Python file `tools.py`, where each one carries the `@tool` decorator. The boolean in `config.py` that brings them in is `ENABLE_TOOLS`, and flipping it moves the demo from Stage 0 to Stage 1.